# A pairing conversation about threads in a Managed Agents async tools client

Two engineers are reading a Python client for a Claude Managed Agents session created with `async_tools={"type": "enabled"}`. In this code, `confirm` asks for approval, `run` executes a custom tool, and `asked` stores custom calls that wait for the server's echo of a confirmation.

```python
is_custom = event.type == "agent.custom_tool_use"
if event.evaluated_permission == "ask":
    if is_custom:
        asked[event.id] = event
    threading.Thread(target=confirm, args=(event,), daemon=True).start()
elif event.evaluated_permission == "allow" and is_custom:
    threading.Thread(target=run, args=(event,)).start()
elif is_custom and event.evaluated_permission != "deny":
    raise RuntimeError(f"Not running {event.id}: its permission is {event.evaluated_permission}")
```

**Ana:** Which events reach this branch?

**Ravi:** `agent.tool_use`, `agent.mcp_tool_use` and `agent.custom_tool_use`. Any of them can be `ask`. With `allow`, we start only custom tools. `deny` runs nothing, and an unknown value on a custom call raises.

**Ana:** One thread is a daemon and the other isn't.

**Ravi:** An approval that nobody answers shouldn't hold up program exit, so `confirm` is a daemon. A tool that is running should finish first, so `run` isn't. `confirm` also takes a `threading.Lock`, which shows a person one approval at a time.

**Ana:** Suppose a confirmation appears that we never sent.

**Ravi:** `confirm` adds the call ID to an `approved` set when it allows a call, and `run` begins with this check:

```python
if call.evaluated_permission == "ask" and call.id not in approved:
    raise PermissionError("this client didn't approve the call")
```

That exception goes back as an error result, and the tool doesn't run.

**Ana:** And if a reply fails to send?

**Ravi:** The call waits until it's answered, so confirmations and results use `client.with_options(max_retries=100).beta.sessions.events.send(session.id, events=[reply])`.